Two article summaries that can wait do not need two separate synchronous calls to Claude. Take the parameters that each Messages API call would have used, place them in a `params` object, and pair that object with a unique label in `custom_id`. The resulting list, passed as `requests` to the Message Batches API, forms a Message Batch.

```json
{
  "requests": [
    {
      "custom_id": "summary-a",
      "params": {
        "model": "claude-opus-5-6",
        "max_tokens": 1024,
        "messages": [{"role": "user", "content": "Summarize: ..."}]
      }
    },
    {
      "custom_id": "summary-b",
      "params": {
        "model": "claude-opus-5-6",
        "max_tokens": 1024,
        "messages": [{"role": "user", "content": "Summarize: ..."}]
      }
    }
  ]
}
```